Which Claude model should a new project try first? For most workloads, the answer is the one built for knowledge work and agentic coding over long runs. The same model is a typical pick when the job is computer use, a workflow that leans heavily on vision, engineering of complex systems, refactoring at large scale or a multihour autonomous coding agent. That model is Claude Opus 5.6, and requests to the Claude API select it with the ID `claude-opus-5-6`.